A developer who wants to limit how much one agent session can spend in Claude Managed Agents, which is in beta, can give that session a hard ceiling when creating it. Spending is measured as list cost, meaning that all of the session's consumption is priced at public list rates. New model requests stop when the accumulated figure reaches the ceiling. The ceiling is the `max_list_cost` value, whose amount is in cents (`"125"` is $1.25), and it lives in the optional `budget` object of the session create request.